A site reliability engineer prefers to keep her hands on the keyboard. She has just opened a review panel of the changes Claude Code made to her deployment scripts and wants to move forward, go back and get out without reaching for the mouse.

The panel is the pane of Replay Theater, a Claude Code mod in anthropics/claude-code-playground that shows one file edit per step. It answers to these keys:

| Key | Does |
|---|---|
| `n` | Next step |
| `p` | Previous step |
| `c` or `Escape` | Close the pane |

From "step 2 of 5", pressing `n` takes her to the third edit and `p` takes her to the first. A colleague who prefers the mouse can click the Prev, Next and Close buttons, since mouse clicks work too.